A web developer is wiring up the button that sends a customer to Zoom to approve access, and she needs the exact link and the meaning of each value in it.

For Zoom User OAuth 2.0, the Zoom plugin's Authentication Guide (in Anthropic's `knowledge-work-plugins` repository) says to redirect users to this authorization URL:

```
https://zoom.us/oauth/authorize?response_type=code&client_id={clientId}&redirect_uri={redirectUri}&state={state}
```

Four parameters appear. `response_type` is always `code`. `client_id` is the client ID of her OAuth app. `redirect_uri` must match a URI registered for that app. `state` is a random string for CSRF (cross-site request forgery) protection, and it comes back to her callback along with the authorization code once the user grants permission.